"Come up with starting use cases for AI", a lesson in the Claude Academy course AI Fluency for Scientists (beta), has learners open claude.ai, start a new chat and send this prompt with the blanks filled in from their own notes:

```
I'm a [your role] and my work focuses on [your research area]. I'm deciding what I want to use AI for. Here are my notes.

What takes too long: [what takes too long]
What I would do instead: [what you would do instead]
What I want to keep doing myself: [what you want to keep]

Advise me on how AI can best help me in my work. Think ambitiously, and push my thinking forward.
```